One yes-or-no call per Slack message, with each message judged in isolation, used to determine whether Claude acted proactively in a channel. Because Claude saw only one message at a time, the surrounding conversation played no part in the decision. The component making those calls was a lightweight classifier, which Anthropic took out of Claude Tag, its Slack product, in the update of August 13, 2026.